The Commercial Legal plugin for Claude Cowork is one of twelve practice-area plugins for legal teams. It reviews vendor agreements, non-disclosure agreements (NDAs) and SaaS subscriptions against a team's playbook of standard positions, whether that playbook is sales-side or purchasing-side. Beyond review, the plugin tracks renewals and cancel-by deadlines before they are missed, routes escalations to the right approver, and translates reviews into summaries that business stakeholders will actually read. Its skills include /review, /stakeholder-summary and /cold-start-interview.